**How to Begin Drafting Section 8.1, Efficacy Assessments**

These steps follow FDA-Clinical-Protocol-Template.md, the protocol format bundled with the clinical-trial-protocol skill in the anthropics/healthcare repository. The format is suggested for NIH-funded Phase 2 and 3 trials under an Investigational New Drug (IND) or Investigational Device Exemption (IDE) application.

1. Leave the Section 8 heading, "Study Assessments and Procedures," empty. Text belongs only under its subheadings.
2. Under 8.1, list and describe every procedure and evaluation that supports the determination of efficacy, guided by the protocol's primary and secondary objectives.
3. Lay out the sequence of screening events and the decision points on eligibility. State the window before enrollment in which screening must be performed; the template's example is within 28 days prior to enrollment.
4. If a separate screening protocol exists, explain how it will identify participants for this study.
5. Discuss any special conditions that must be achieved during enrollment and/or the first administration of the study intervention (the drug, biologic or device under study).
6. Describe how the intervention is administered and what follows administration, such as assessment of vital signs. Add specifics for later follow-up visits and unscheduled visits.
7. Note whether a specifically qualified person, for example a physician or psychologist, should carry out any assessment.
8. Explain in full the definitions used to characterize outcomes. The template's examples are criteria for acute myocardial infarction, classification of a stroke as thrombotic or hemorrhagic, and the distinction between a transient ischemic attack and a stroke.
9. Plan to capture the rationale at the final visit for participants who discontinue or withdraw early.

The skill's README states that its protocols are preliminary and do not constitute FDA or IRB determination or approval.